Some of a fourth-grade teacher's students stare at a blank line for minutes, yet the frames she found online gave away so much that children only filled in one obvious word. She wants help that gets a pencil moving without doing the thinking.

The `k12-lesson-plan-creation` skill for Claude for Teachers (GitHub: anthropics/k12-teacher-skills) calls this kind of help a sentence support and defines it in its output contract. A sentence support is plain text placed where students write, and it takes one of two forms. It can be a starter to begin from, such as "One central idea is…", or a fill-in frame whose blanks are sized for the student's handwriting. The limit is stated directly: a support helps the student start, not answer, and it never pre-fills what the task asks for.